**On-call runbook: four Managed Agents webhooks that may need a person**

Webhook payloads from Claude Managed Agents contain only an event type and resource IDs, so most entries below involve a lookup.

**`vault_credential.refresh_failed`.** An MCP OAuth credential stored in a vault could not be refreshed. The payload identifies it in `data.vault_credential_id`; include that ID in the alert.

**`deployment_run.failed`.** A scheduled run ended without creating a session, so there is no session to inspect. Fetch the deployment run named by `data.deployment_run_id` and read `error.type` and `error.message`. Its counterpart, `deployment_run.succeeded`, says only that the session was created. To follow the work, take `session_id` from the fetched run and subscribe to that session's events.

**`deployment.paused`.** Ask first whether a teammate requested the pause. Otherwise it was automatic: a scheduled run met a non-recoverable error, meaning an archived subagent or an environment that is archived or missing. Rule out rate limits, because recoverable failures never pause a deployment automatically.

**`session.status_idled`.** The agent is waiting for a tool approval, a custom tool result or the next message, or the session has paused at its budget. Retrieving the session will not reveal which, as the session object lacks a `stop_reason` field. List the session's events, find the most recent `session.status_idle` event (the stream's name, which differs from the webhook's), and read `stop_reason` there. When the value is `budget_reached`, do not send a `user.message` to nudge the agent: it is rejected with a 400. The session resumes only once its budget is changed or removed.

One gap affects this last entry. In sessions that use async tools, a call waiting on your side might not trigger `session.status_idled`, so silence does not prove that nothing is pending.